**The pilot's noise floor in a Claude eval**

The noise floor is the amount by which an eval's score varies with no real change to the app. For a Claude-powered app it comes from the pilot, the initial run on the full input set if that is cheap or on a handful of inputs if not. Before the full run, the pilot's noise floor is placed next to the size of the change that the eval is meant to detect.